**We're in the Cyber Verification Program already. Will that clash with EFS?**

Those two work together. Enterprise Frontier Safeguards (EFS, in beta), which you can set up on Claude Platform on AWS, can be combined with the Cyber Verification Program.

Don't extend that to every program, though. Some Anthropic access programs are incompatible with EFS. For that reason, give your Anthropic account team or Anthropic support a list of the programs your organizations use. If your company runs several organizations, include the programs for each of them in what you send.